**`downloads.claude.ai` and the Claude Science app window engine**

`downloads.claude.ai` is the domain from which the Windows version of the Claude Science desktop app downloads its app window engine, about 150 MB, on first launch. The standalone app has since closed, and Claude Science is now in Claude. If the Windows app reports that it couldn't set up the app window engine, it usually couldn't reach that domain. Check the internet connection, and on a corporate network ask IT to allow `downloads.claude.ai`.